# On-call log: the agent sync job goes red

*The job syncs our Claude Managed Agents files with `ant apply`, from Anthropic's `ant` CLI.*

**09:05** Paged. A merge to the default branch triggered the apply step, which refused `deployments/nightly.md`. Git history shows no edit to that file.

**09:12** Reread the pipeline. Pull requests get `ant apply --dry-run agents environments deployments`. The `--yes` form runs only on push to the default branch, since the merge is the approval, and `claude-lock.json` is committed afterwards. That matches the intended setup.

**09:18** Checked the working directory and arguments. The job runs at the repo root, where `claude-lock.json` (the record of resource IDs) lives, and it names our three resource directories. It avoids `.`, which would also apply look-alike files elsewhere in the repo. Nothing wrong here.

**09:26** `ant --version` on the runner reports a release older than 2.18.0. Some of those versions read the `async_tools` field in a deployment's response as an edit and refuse a deployment nobody touched. Upgraded the runner to 2.18.0.

**09:40** Refused again, for a different reason. From 2.18.0, `ant apply` declines any deployment that was paused or unpaused since its last apply. Last night's run failed and the server paused the deployment, which counts.

**09:48** Getting past this takes `--force`. Asked Lena, who owns these resources, to check that nobody made other changes to them.

**10:10** Lena confirmed and approved. She ran the forced apply from the repo root and committed `claude-lock.json`.

**10:15** Declined a suggestion to leave `--force` in the pipeline, because the check for other people's changes has to precede each use of the flag.